`cma-server reseal`, run with `-config /etc/cma-server/config.yaml`, encrypts the secrets that remain unencrypted in a Docker Compose installation of self-hosted Claude Managed Agents. Run these commands in the new Compose directory. The first starts the server, and the second picks the binary for the container's architecture, `linux_amd64` on x86_64 or `linux_arm64` on aarch64:

```bash
docker compose up --build -d cma-server
docker compose exec cma-server sh -ec '
  case "$(uname -m)" in x86_64) plat=linux_amd64 ;; aarch64) plat=linux_arm64 ;; esac
  exec "/opt/cma-server/bin/$plat/cma-server" reseal -config /etc/cma-server/config.yaml'
```